Two friends compare notes in late September 2026. Leila manages a small marketing agency on a Team plan, and Owen works at an insurer on an Enterprise plan. Each has heard that Claude can now draw on a person's own calendar or drive from a Slack channel, and each wants to know when it arrives for them.

The feature is personal connectors in Claude Tag (beta), Anthropic's product for adding Claude to a Slack channel. It lets Claude use the tools a person has connected to their Claude account for requests that person makes in a channel. As of Anthropic's September 24, 2026 announcement, it was rolling out on Team plans, with Enterprise plans to follow. Leila's plan was therefore in the rollout under way, and Owen's was to come afterward. There is nothing to install.